**Recognizing a Slack channel Bundle Target in JSON**

A `type` of `"slack_channel"` marks a Claude Tag Bundle Target whose Bundle is attached to a Slack channel. In the sample below it appears with `slack_channel_id`, an `id`, and a `created_at` timestamp of `2019-12-27T18:11:19.117Z`.

```json
{
  "id": "id",
  "created_at": "2019-12-27T18:11:19.117Z",
  "slack_channel_id": "slack_channel_id",
  "type": "slack_channel"
}
```

This object is the example 200 response of the Claude API's beta Get Bundle Target endpoint.